**Q: I just started customizing Claude Code and there seem to be a bunch of ways to do it. What are my options, and does it matter which I pick?**

Claude Code gives you five customization options: skills, the CLAUDE.md file, subagents, hooks, and MCP servers. Each one solves a different problem. CLAUDE.md holds always-on project standards, and skills supply task-specific expertise on demand. Subagents handle delegated work in an isolated context, hooks run operations when events occur, and MCP servers provide external tools and integrations.

The choice does matter. Picking the wrong feature can add unnecessary complexity or leave you building the wrong thing, so identify the problem first and then select the feature designed for it.